**Scraping a few internal dashboards. Any precondition for in-page scripting?** *My browser container has open internet access, and letting Claude run JavaScript would simplify extraction.*

Restrict the network first. The `javascript_exec` member of Claude's browser toolset (beta, in the Python and TypeScript SDKs) runs a script in the page, and a script can send the page's content to any address the browser is able to reach. With open internet access, that means anywhere. Keep `javascript_exec` off, which is its default, until egress rules (network rules on outbound traffic) limit the browser's connections to the hosts the task needs, in your case the dashboards. The URL policy is no substitute, since it checks only the URL in a `navigate` call. Enabling the member also requires a `confirm` callable.